# What a `/code-review` report includes

The `/code-review` command in Claude Code checks the changes on a branch for correctness bugs. Three controls shape what comes back: the effort level, the visibility of lower-severity findings, and the cap on the number of findings.

**Effort.** An effort level typed after the command, as in `/code-review low`, trades coverage for confidence. A `low` review reports the findings it is most confident in, which means fewer false positives. The levels from `medium` through `max` broaden coverage.

**Severity.** A *pre-existing* bug was already in the codebase and the change leaves it as it was. A *nit* is a minor issue, such as a misleading log message. On Fable models and on Claude Opus 5.5 or later, a review below `max` effort hides both kinds by default. The exception is a finding that Claude marks as a security problem or as a violation of `REVIEW.md`, the file of review rules, which still appears. This default applies in the terminal. It reaches `claude -p` and the Agent SDK from Claude Code v2.1.347, and the VS Code extension, the desktop app and cloud sessions from v2.1.348. Two flags, available from v2.1.339, bring the hidden findings back, singly or together:

```text
/code-review --include-nits --include-pre-existing
```

**Count.** From v2.1.288, `--max-findings <n>` replaces the review's usual limit with `n`, and `--max-findings all` lifts the limit. One ceiling remains. A review that reports through the `ReportFindings` tool, which Claude uses when a host application such as the desktop app requests a findings list, reports 32 findings at most.

A broad pass over one directory can combine all three controls:

```text
/code-review high --include-nits --max-findings all src/auth
```